**Experiment plan: measuring a Claude workload with thinking disabled**

**Hypothesis.** Disabling thinking, the reasoning tokens that a Claude model produces apart from its reply, shortens a task on the Claude API. With those tokens gone the task usually does finish sooner. Among the latency levers this one gives up the most capability, and the quality loss can be large, so the experiment scores answers as well as timing them.

**Precondition.** Confirm that the candidate model takes the setting. Support is not uniform. Some models accept a setting that switches thinking off, or switches off only the up-front thinking before the reply starts, at some effort levels (effort sets how many tokens the model spends). Other models reject it. Record the model and the effort level for each run.

**Measurements.**

1. Quality on the eval, the scored task set, with thinking on and with it off.
2. Seconds per completed task.
3. Output tokens per task. Some models that can no longer think shift their reasoning into the visible reply, which makes the reply longer.

**Out of scope.** The experiment is read at the typical task and at p90, the time within which nine tasks in ten finish. It makes no claim about p99, the slowest tasks. Thinking off shares this limit with effort, model selection and input-token trimming: all of them speed up ordinary tasks and none puts a ceiling on the tail. That ceiling comes from limits, retries and hedges, and picking among those starts with learning why the slow tasks run slow.

**Decision rule.** Adopt the setting only if the seconds saved justify the measured quality change.